**Q: New to this. I cloned Anthropic's Claude Code Migration Kit and see a templates folder. What's in there?**

Three template files, plus an explanation of why each rule exists. The `templates/` directory of the Claude Code Migration Kit contains `RULEBOOK.md`, `inventory.tsv` and `settings.json`. The kit's README lists it this way:

```
templates/       RULEBOOK.md, inventory.tsv, settings.json (+ why each rule exists)
```

In a structure-preserving migration (same architecture, same data structures, new language), the rulebook works as a lookup table for how each construct translates. The `settings.json` file bans expensive operations by configuration. You copy it yourself to the target repo's `.claude/settings.json` before prompt 03, and `templates/settings.README.md` is the file to consult when you do.